Claude Code helped Anthropic's Security Engineering team during incidents, Anthropic reported on July 24, 2025. The team fed it stack traces and documentation to trace control flow through the codebase, and problems that typically took 10-15 minutes of manual scanning were resolved 3x as quickly. The team also had Claude ingest multiple documentation sources and produce markdown runbooks and troubleshooting guides. These condensed documents served as context for debugging real production issues, which was often more efficient than searching full knowledge bases.